**The limits of rule-based accounting automation**

Rule-based automation had taken traditional accounting software as far as it could go, and teams were still weighed down by manual work, according to an Anthropic case study. One provider responded by looking at usage data and at the time spent in its own software, then ranking AI projects on that basis. The aim was quicker monthly closes with accuracy and auditability preserved. The provider was Campfire, which serves high-growth tech companies with a Claude-powered platform.